**Q: Our Python code uses `AnthropicVertex`. I assumed any Claude setup on Google Cloud counts as "Anthropic managed," so can I follow those steps?**

No. The Python SDK client `AnthropicVertex` means you are on the Google managed service, in which Google operates Claude models as part of Google Cloud's Agent Platform. Two other signs point the same way: request URLs with an Agent Platform host such as `aiplatform.googleapis.com`, and Claude models on the Model Garden page of the Google Cloud console.

The steps for Claude Models on Google Cloud (Anthropic managed) are written for a different service, one that uses the `AnthropicGoogleCloud` client and the host `claude.googleapis.com`. For your code, follow the guide "Set up Claude on Google Cloud (Google managed)."